Product managers can check application health without building an analytics dashboard when an agent watches production logs and metrics on a schedule. Rakuten reports that its power users do this with scheduled deployments in Claude Managed Agents. Teams across the company also rely on the feature to turn spreadsheet data into a report or deck on a weekly or monthly cadence.